Resuming a paused Claude Enterprise export two days later with a saved `next_page` token will work, yet it may pass over some sessions. The ones at risk have oldest retained activity that is about to leave the retention period, since a stale cursor is judged against the retention boundary as it stands now. For the Compliance API's list of local sessions, those on users' machines, the guidance is to complete a list walk within 24 hours of starting it.